**How tomorrow's session finds today's agent**

An agent made in Claude Managed Agents outlives the Ruby process that created it, because agents are persistent. A session started later does not rebuild the agent; it names it. For that to work, the application has to save something when the agent is created and read it back for each subsequent `client.beta.sessions.create` call. The thing to save is the ID returned by `client.beta.agents.create`, available as `agent.id`, and it is passed as the session's `agent:` argument.